**Q: I've got a call coming up and want something real to open with. Where do the contact-research skill's conversation ideas come from?**

They come from its last two steps. The Common Room contact-research skill first takes a short snapshot of the contact's company: open opportunities, expansion or churn signals, whether other contacts there are active, and how this person's engagement compares to theirs. It then has Claude pick the 2–3 strongest hooks. A hook can be a recent activity of the contact's own, a page they visited that signals evaluation, a job change or company news, their role in an active deal, or their persona from Spark, Common Room's research on the person. Both steps are skipped for people found only in Prospector, outside your workspace.